A health coach advising an app team sees that new users seem a little lower in spirits after their first few chats. He asks whether that means the assistant is failing, and how it should talk to people who are ill long term.

Juno, an AI health assistant that runs on Claude, has seen a similar curve. Its semantic analysis showed that user mood often dips over the first few sessions, when Juno isn't simply telling people what they want to hear, then climbs over time. Juno's prompts draw on motivational theory, guiding people toward their own realizations rather than naming what's wrong. They also rely on CEO Marshall Gould's Oxford research, which showed that people with chronic illness engage roughly eight times more with encouragement and small wins than with negative content.